**Q: I'd love to hand my quarterly data analysis to Claude, since it eats hours every time, but how could I ever trust the numbers?**

Use the delegation diligence loop, which means testing AI against data you already understand. Pick a specific analytical task you do regularly and want to delegate. Find past data where you have already completed the analysis, such as last quarter's. Work with Claude to reproduce what you did, evaluate what works and what doesn't, refine your approach, and test again. If Claude can match your known results, you know how to use it and can trust it for similar future tasks. If it can't, you have learned that this is a task you shouldn't delegate.